**Zoom Contact Center endpoint inventory in the Zoom plugin**

The Zoom plugin, found at `partner-built/zoom-plugin` in Anthropic's knowledge-work-plugins GitHub repository, ships a reference file that inventories the Zoom Contact Center API. Its methods and paths are generated from the official Zoom API Hub OpenAPI document, and every path is relative to the base URL `https://api.zoom.us/v2`. Operations are grouped under tags, which are named categories of endpoints. The Skills tag holds 11 operations, SMS holds 1, Teams holds 14, Users holds 22 and Variables holds 13.